`WithOpenTelemetryConversationID("conv_42")` is an option from the `option` package of the Anthropic Go SDK that carries an OpenTelemetry conversation ID, given as a string. Used as a request option, it follows `ctx` and `params` in the arguments of `client.Messages.New` and sets the conversation ID for that one call:

```go
message, err := client.Messages.New(ctx, params, option.WithOpenTelemetryConversationID("conv_42"))
```